`product_surface` values that begin with `office_agents` identify Claude for Microsoft 365 sessions in Excel, PowerPoint, Word, and Outlook. For those sessions, the local session endpoints of the Claude Compliance API came out of beta on September 24, 2026. The announcement named only these four Microsoft 365 applications as covered by the change.